# Decision guide: naming a file in a Claude Code plugin

The plugin-structure skill in Anthropic's plugin-dev plugin sets naming conventions by file type. Most rely on kebab-case, meaning lowercase words joined by hyphens. Find the kind of file you are creating below.

**Is it a command?** Use a kebab-case `.md` file. The file name becomes the slash command, so `code-review.md` gives `/code-review` and `run-tests.md` gives `/run-tests`. Keep the name to 2-3 words, like `review-pr` or `run-ci`.

**Is it an agent?** Use a kebab-case `.md` file whose name describes the role, such as `test-generator.md` or `performance-analyzer.md`. If the agent relates to a command, keep the names consistent: a `test-runner` command pairs with a `test-runner-agent` agent.

**Is it a skill?** The name belongs to a directory, such as `api-testing/` or `database-migrations/`. Name it in kebab-case after its topic.

**Is it a script?** Choose a descriptive kebab-case name and the appropriate extension, as in `validate-input.sh`, `generate-report.py` or `process-data.js`.

**Is it documentation?** Write a kebab-case markdown file, for example `api-reference.md` or `migration-guide.md`.

**Is it configuration?** Use the standard name, which is `hooks.json`, `.mcp.json` or `plugin.json`.

**Does the name state a purpose?** The skill counts `code-quality-checker.md` and `api-integration-testing/` as good names. It advises against vague ones such as `utils/`, `misc.md` and `temp.sh`.